A developer maintaining a warehouse operations agent builds requests from many kinds of content and can't be sure the final block is one where a cached prefix may end. She is sketching error handling for that case before adding a top-level `cache_control` field to her Claude Messages API calls.

That particular handler would have nothing to catch. Automatic prompt caching, which the top-level field enables, deals with the situation silently. If the last block isn't eligible as a target for the cache breakpoint (the point where the cached prefix ends), the system walks backward to the nearest block that is eligible. If it finds none, caching is skipped.

For her agent, this means the cached prefix may end earlier than the final block, or a request may cache nothing. This applies wherever automatic caching is offered, which is every platform except Amazon Bedrock (`bedrock-runtime`).